# Two engineers talk through an Azure subscription link

*Mei and Daniel are linking an Azure subscription in Anthropic's Verification Portal for Claude Platform.*

**Mei:** It keeps saying “Couldn’t verify access”. I've retried and ruled out the causes listed under the message. Anthropic's app even has the Reader role, because Sam assigned it in the Azure portal.

**Daniel:** Sam's assignment is the thing to fix. When the Reader role was given some other way than the Verification Portal's setup, you delete that role assignment. A subscription owner then reruns the second of the two commands that the Verification Portal shows.

**Mei:** Done. Verification passed, but the subscription didn't link. Should I undo the Azure setup?

**Daniel:** Leave it alone, since access checked out. Do our own customers use Claude through our product?

**Mei:** No, only our staff use it.

**Daniel:** Then we go by the message. If customers did use it through our product, we wouldn't link again at all, and we'd contact the account team.

**Mei:** The text is “No Claude usage found in Microsoft Foundry for this subscription”.

**Daniel:** Confirm that this is a subscription where we use Claude. If it has no Claude model deployed, deploy one and link again. If a model is there already, it's a question for the account team.

**Mei:** Nothing is deployed, so I'll do that. What else might I see?

**Daniel:** “Claude usage in this subscription is already linked somewhere else” gets one more linking attempt, and a repeat goes to the account team. “This subscription couldn’t be linked” goes straight to them, along with the subscription ID.